**Case study: Why Norway's sovereign wealth fund adopted Claude**

Norwegian Bank Investment Management (NBIM) manages Norway's sovereign wealth fund. Anthropic's financial services guide to building autonomous AI agents describes that fund as the world's largest, at $1.8 trillion. It trades around the clock across global markets, and it funds 20% of Norway's state budget.

The organization behind the fund had a workforce of 700 people, and it faced the challenge of scaling its operations without expanding that headcount. Two requirements had to be met together. Efficiency needed to rise dramatically, and NBIM's high standards for investment analysis and decision-making had to be maintained. NBIM turned to AI as its answer to this problem.

For the deployment, NBIM partnered with Anthropic and AWS and brought Claude to the entire organization in a comprehensive AI transformation program. The implementation pairs Claude for Enterprise with custom API integrations, and the work it supports runs from investment analysis to administrative tasks. NBIM attached a specific goal to the program: efficiency gains of 20% across all operations.

According to Anthropic's guide, the transformation delivered measurable results within its first year. Among them was a 20% efficiency improvement, achieved by June. The figure of 20% therefore carries three meanings in this case, and they are worth keeping apart: the share of Norway's state budget that the fund supplies, the efficiency goal that NBIM set, and the efficiency improvement that the guide reports.